**Annotated listing: a minimal Python call to Claude Sonnet 5.6**

```python
client = anthropic.Anthropic()

response = client.messages.create(
    model="claude-sonnet-5-6",
    max_tokens=4096,
    messages=[
        {
            "role": "user",
            "content": "Analyze the trade-offs between microservices and monolithic architectures",
        }
    ],
    output_config={"effort": "medium"},
)

print(f"Stop reason: {response.stop_reason}")
for block in response.content:
    if block.type == "text":
        print(block.text)
```

**The effort line.** `output_config={"effort": "medium"}` sets effort. No other request parameter influences how much Claude Sonnet 5.6 thinks.

**The missing `thinking` field.** Leaving it out does not switch thinking off. Claude Sonnet 5.6 has a single mode, adaptive thinking, where the model itself determines when to think and how much. Writing `thinking={"type": "adaptive"}` is the explicit alternative to omitting the field, which the C# and Go SDKs call `Thinking`. A request cannot disable thinking or give it a token budget.

**The response loop.** The code prints `response.stop_reason`, then walks through `response.content` and prints `block.text` only for blocks whose type is `"text"`. That filter matters because a `thinking` block can come first.

**Why the request is accepted.** A Messages API request to this model can get a 400 error for breaking any of five rules, and the listing satisfies each one:

| Rule | How the listing complies |
| --- | --- |
| Omit `thinking` or set its type to `"adaptive"` | The field is omitted. |
| Leave everything before returned thinking blocks unchanged | No thinking blocks are sent back. |
| Use `auto` or `none` for tool choice | No tool is forced. |
| Omit `temperature`, `top_p` and `top_k` | None of the three appears. |
| Don't finish `messages` with a prefilled assistant turn | The last turn is from the user. |